Requiring approval for all agent toolset tools at once takes a single setting in the Claude Managed Agents beta. When creating the agent, put the policy in the toolset entry's `default_config.permission_policy`, and it covers the whole of `agent_toolset_20260401`. Below, the Python SDK creates a `claude-opus-5-6` agent with `always_ask`, the policy under which each call waits for you:

```python
toolset = {
    "type": "agent_toolset_20260401",
    "default_config": {"permission_policy": {"type": "always_ask"}},
}
agent = client.beta.agents.create(
    name="Coding Assistant", model="claude-opus-5-6", tools=[toolset]
)
```